**Q: Two Claude for commerce plugin commands both mention evals, and I can't tell them apart. Is one redundant?**

They overlap only in that both write cases. In the Claude Code plugin for Claude for commerce, `/add-commerce-flow` is mainly about extending an existing agent with one flow, and the eval cases it writes are the first ones for that flow alone. `/author-commerce-evals` produces the suite itself: the runner, the first cases against your own catalog, and the replay gate for CI. Ask yourself what is missing. When you lack a runner or a CI gate, reach for `/author-commerce-evals`. When the agent lacks a capability, `/add-commerce-flow` adds it along with its skill, its tool wiring, and its starter cases.